**Why a mod's additions to Claude's question dialog don't appear**

If a Claude Code mod returns a custom tree for the dialog in which Claude asks the user a question, and the standard dialog appears anyway, the tree broke one of the rules for that spot. Swapping the dialog out through `ui.render` isn't possible. Additions are accepted only when the mod's elements sit above the reference that `next(e)` returns and that reference occurs in the tree exactly one time. These limits belong to the render site named `AskUserQuestion`.